Outbound connections are a network requirement of the Claude Enterprise MCP tunnel stack, the containers that connect private Model Context Protocol (MCP) servers to claude.ai. The tunnel client, `tunnel-client`, connects out to Anthropic with a connect token and stays connected, and Claude's encrypted requests arrive over that path. The network that hosts the stack has to permit these outbound connections. The stack can also reach Anthropic through an HTTP forward proxy.